**Q: Having added async tools to my Claude Messages API app, I figured every call now gets a "running" placeholder first, even my `list_packages` tool, which finishes at once. Correct?**

No. Running results are for slow work that continues in the background. When a call completes immediately, read the `tool_use` block from Claude's response, run the tool, and format a `tool_result` block as the reply. Its `tool_use_id` names the call being answered.

Should the quick tool fail, answer the call with a `failed` result and don't let the error end your loop. In Python:

```python
{
    "type": "tool_result",
    "tool_use_id": tool_use_id,
    "content": "list_packages: could not read the repository.",
    "status": "failed",
}
```